The scoring sheet for a museum audio-tour writer has three items: two minutes per stop, no jargon, one question for the listener. Its developer wants a second pass that marks each script against that sheet. On the company's self-hosted Claude Managed Agents server, his request comes back with a `400` error.

He sent a `user.define_outcome` event. Outcomes, in which a grader checks the agent's work against a rubric, aren't available on a self-hosted server, and that event gets a `400` error there. The task goes in a `user.message` event instead. With the Python SDK:

```python
import os

from anthropic import Anthropic

client = Anthropic()

client.beta.sessions.events.send(
    os.environ["SESSION_ID"],
    events=[
        {
            "type": "user.message",
            "content": [
                {
                    "type": "text",
                    "text": "Write the tour script: two minutes per stop, no jargon, one question for the listener.",
                }
            ],
        },
    ],
)
```

The message states the requirements to the agent, but no grader checks the result against them.